**I figured the files Claude's script writes during programmatic tool calling vanish when the request ends. Is that so?**

Don't assume that. Programmatic tool calling on the Claude API, where Claude writes code that invokes your tools, is built on the code execution infrastructure and runs in the same sandbox containers as the code execution tool. Data in those containers is retained for up to 30 days, and that includes execution artifacts and outputs.

The feature is not eligible for zero data retention, and it is not HIPAA eligible either. These terms apply to `/v1/messages` requests that use the `code_execution` tool.